**Enabling HIPAA on Claude without a sales or legal cycle**

No separate contract has to be signed and sent back when an eligible Claude Enterprise organization turns on HIPAA. The process takes place in organization settings and needs neither a sales cycle nor a legal one. The terms offered there are standard, and changes to them aren't possible. Acceptance happens when "Accept and Enable HIPAA" is clicked, because the Business Associate Agreement (BAA) is presented in click-to-accept form within the flow.